During an on-call shift, Ahmed found that one of his company's own machines for Claude Code sessions had vanished from its pool. Most of its work went back into the queue, but one session stopped moving.

The Compliance API activity feed records `claude_code_runner_deleted` when a self-hosted Claude Code runner is forcibly removed from its pool:

```
GET /v1/compliance/activities?activity_types[]=claude_code_runner_deleted
```

The activity carries `runner_id`, the removed runner (for example "ccrunner_01HX..."), and an optional `runner_pool_id`, the pool it was removed from (for example "ccpool_01HX...").

A forced removal would account for both symptoms. Sessions assigned to the removed runner are returned to the pool queue, with one exception: a session that had already been requeued repeatedly is marked stuck instead of being requeued again. Ahmed matches the missing machine's runner ID against the entries, then checks whether the idle session was marked stuck.